A small newsroom uses an agent to fact-check articles. No story should need more than a modest number of helper agents, so the developer added a line to the prompt asking the agent to keep jobs small. She would prefer a limit in the server's configuration.

On self-hosted Claude Managed Agents, helpers like these come from dynamic workflows, a beta feature in which an agent writes a script that starts many agents and combines their results. Each execution is a workflow run, and by default one run can start 1,000 agents.

The setting for run size is `workflows.max_agents_per_run`, the number of agents that each new run can start. She lowers it in the settings file and applies the change. The separate settings `workflows.max_live_threads_per_run` and `workflows.max_live_threads` govern how many agents work at once.